**How does an MCP Working Group show what it's building and whether it's succeeding? And do discussion-only groups do the same?**

A Working Group (WG) uses the "Deliverables & Success Metrics" section of its charter, as defined by SEP-2149 (a Final process proposal created 2025-01-15). It has two parts. The Active Work Items table has the columns Item (such as a SEP number and name), Status (Draft, Review or Approved), Target Date and Champion. Success Criteria state measurable outcomes for the WG's success.

Interest Groups, the discussion-focused type, do not track formal deliverables. They may still list current discussion topics or planned outputs, such as problem statements and recommendations, in their charter.